Whether a swarm's tasks come from an existing file or are built up through questions is settled by one choice during setup. A user with a task list ready selects File, is asked for its path, and has the file checked for existence and correct format. Someone who wants help selects Guided and enters iterative task creation. A third option, Custom, stands for any other approach. In the multi-agent-swarm plugin's launch command for Claude Code, shown in the command-development skill of Anthropic's plugin-dev plugin, this question has the header "Task setup".